The Admin API is the programmatic interface for managing Claude Platform workspaces, the units that separate projects, environments or teams inside one organization. Through it you can create a workspace, list existing workspaces and archive one. It also covers workspace membership: adding a member, changing a member's role and removing a member. Both the workspaces themselves and the organization's members are administered at the organization level, not from inside any single workspace.